Rafael, who catalogs plant photos for a garden center, is assembling a bulk Claude job in Python. His pictures sit on disk as files, and he has been about to paste file paths into the request where the picture data belongs.

In a Message Batches API request, an image block with a `"base64"` source expects a base64 string in its `data` field. Producing one takes four steps: open the file in binary mode (`"rb"`), read the bytes, encode them with `base64.b64encode(binary_data)` and turn the result into a string with `.decode("utf-8")`. The Claude Cookbook batch example (October 8, 2024) wraps these steps in a helper:

```python
import base64

def get_base64_encoded_image(image_path):
    with open(image_path, "rb") as image_file:
        binary_data = image_file.read()
        base_64_encoded_data = base64.b64encode(binary_data)
        base64_string = base_64_encoded_data.decode("utf-8")
        return base64_string

image_block = {
    "type": "image",
    "source": {
        "type": "base64",
        "media_type": "image/jpeg",
        "data": get_base64_encoded_image("fern.jpg"),
    },
}
```

The block then goes in a user message's content list inside `params`.